**The `advisor` roster entry**

`{"type": "advisor", "model": ...}` is a roster entry in Claude Managed Agents (beta) that is not an agent. Placed in the `"agents"` list of a coordinator's `multiagent` field, it names a stronger model that the coordinator, the agent directing the team, can consult in the middle of a turn. Unlike a specialist subagent, the advisor has no tools, and it cannot be spawned or messaged. This Python fragment puts it beside two specialist agent IDs.

```python
multiagent = {
    "type": "coordinator",
    "agents": [
        case_study_picker,
        pricing_modeler,
        {"type": "advisor", "model": "claude-opus-5"},
    ],
}
```